**Pull request description: add an eval for the Claude contract-drafting flow (Python)**

**Summary.** This change adds an eval, meaning input examples, a runner and a grader, for the flow in which our app uses Claude to draft contract clauses.

**Scope.** Only the drafting flow is covered. The app has five other Claude flows, and the rule we follow is one flow, one eval. Six flows mean six evals, so the rest wait until someone asks for them. This is not the start of a unified eval.

**Layout.** No eval framework is introduced, no directories move, and the inputs keep the format our fixtures already use. The eval was fitted to the codebase, and the codebase was not reshaped for the eval.

**What gets called.** The runner imports `draft_clause`, our own function that production requests go through. Writing a fresh Claude call in the script was rejected, because it would diverge from production silently and we would be scoring something we do not ship.

**Missing fields.** The runner fails loud. In the code below, `run_case` is our wrapper around `draft_clause` that returns one result dictionary, and `write_row` saves it.

```python
REQUIRED = ("cost_usd", "latency_s", "usage")

row = run_case(case)
if row["ok"]:
    for field in REQUIRED:
        if field not in row:
            raise RuntimeError(f"successful case is missing {field}")
write_row(row)
```

If a case succeeds and a required field is absent, the exception fires before `write_row`, so the incomplete row is never saved.